`cma-server-keys` is the Secret holding two generated keys for the self-hosted Claude Managed Agents server on Kubernetes:

```bash
ENCRYPTION_KEY=$(openssl rand -base64 32)
kubectl -n cma-server create secret generic cma-server-keys --from-env-file=/dev/stdin <<EOF
CMA_SERVER__API_KEY=$(openssl rand -hex 32)
CMA_STORE__CREDENTIALS_ENCRYPTION_KEY=$ENCRYPTION_KEY
EOF
```

The API key is hex and the encryption key is base64. Two more Secrets share the `cma-server` namespace: `cma-server-db` contains `PGPASSWORD`, and `cma-server-upstream` contains `ANTHROPIC_API_KEY`. Keep a copy of the encryption key outside the cluster.